A security-minded team lead, Jonas, put his approved plugin marketplace into the project's `.claude/settings.json` under `extraKnownMarketplaces` and assumed this kept other marketplaces out. A teammate then added an unrelated one without trouble.

Claude Code splits these jobs between two keys. `extraKnownMarketplaces` is a team convenience. It can live in any settings file, it registers marketplaces that are missing, and settings of higher precedence can override it. It is not the key that blocks additions.

Blocking belongs to `strictKnownMarketplaces`, which exists for organizational policy enforcement. It is valid only in managed settings, the ones an organization deploys. It rejects marketplace additions that aren't on its allowlist, and it can't be overridden because it has the highest precedence. Jonas needs his administrator to set it in `managed-settings.json`, while his project entry can stay to register the team's marketplace.